`present_metrics`, the tool the merchant agent uses to show figures in Anthropic's anthropics/commerce-agents repository, has a limit that the `performance-insights` skill notes. Series that came back under different names can both go in it, but series that differ only by period share a name, and only the last one read can be shown. The skill therefore says to query the current period last, present it, and give the comparable's figures in the text with their period.